`VideoQuality` is a numeric enum exported by `@zoom/videosdk`, the package for the Zoom Video SDK for Web. The video-rendering guide in the Zoom plugin for Claude lists five levels, numbered 0 to 4, from thumbnail up to Full HD. The top level, `Video_1080P`, requires webrtc mode.

```typescript
import { VideoQuality } from '@zoom/videosdk';

// Available quality levels (value = numeric enum)
VideoQuality.Video_90P   // 0 - Thumbnail
VideoQuality.Video_180P  // 1 - Low quality
VideoQuality.Video_360P  // 2 - Standard (recommended default)
VideoQuality.Video_720P  // 3 - HD
VideoQuality.Video_1080P // 4 - Full HD (requires webrtc mode)
```